**Q: Our settings deny a tool I need for a quick job. I always thought command-line flags beat config files, so can I pass `--allowedTools` to Claude Code and get around it?**

That won't work. The `--allowedTools` flag adds allow rules for a single session, much like temporary entries in `permissions.allow`. It doesn't cancel deny rules: if a deny rule in any settings file (user, project, local or managed) names the tool, Claude Code still blocks it.

This follows from how permission rules are evaluated. Claude Code checks `deny` rules first, then `ask`, then `allow`, and the first match decides. The allow rule from your flag is never reached when a deny rule has already matched.